**`BetaCompactionConfig` has no trigger and no pause flag**

`BetaCompactionConfig`, the Claude beta Messages API object that compacts a whole conversation into a signed `compaction` block summarizing its messages, includes neither a trigger nor a pause flag. Sending the parameter is what compacts the conversation. Nothing is sampled after the `compaction` block, so the block is returned alone.